**Zoom Whiteboard MCP server URL? And is SSE the one to use?**

SSE is only the fallback. The `zoom-mcp/whiteboard` skill in the partner-built Zoom plugin (GitHub repository anthropics/knowledge-work-plugins) lists two endpoints for Zoom's Whiteboard MCP server, one for each transport:

| Transport | URL |
|---|---|
| Streamable HTTP (recommended) | `https://mcp-us.zoom.us/mcp/whiteboard/streamable` |
| SSE (fallback) | `https://mcp-us.zoom.us/mcp/whiteboard/sse` |

Streamable HTTP is the recommended choice, so point your client at the URL ending in `/streamable`. Both addresses share the host `mcp-us.zoom.us` and the path prefix `/mcp/whiteboard/`, and they differ only in the final segment.